The Analytics APIs and the Usage and Cost Analytics API are Anthropic's tools for reporting, meaning usage and cost broken down per user and grouped into time buckets. They serve a different purpose from the Spend Limits API. That API, available to Claude Enterprise organizations only, exists to read and set members' spend limits and to handle members' requests for a higher limit. A usage or cost report belongs with the analytics interfaces, while a change to a member's cap belongs with the Spend Limits API.